**Q: Edge case: a subagent calls `report_findings` and `bash` in the same response. Does the Claude orchestration mode example skip the shell command?**

The command still runs. The subagent loop in the Python example for the Claude API walks every `tool_use` block in the response before deciding what to do. On reaching `report_findings`, the tool a subagent calls to finish, it stores `report = json.dumps(block.input, indent=2)` and moves on to the remaining blocks. Afterward:

```python
if report is not None:
    return report
messages.append({"role": "user", "content": tool_results})
```

Once a report exists, the function returns that JSON string with no further API request, so the bash output from that last response never reaches the model. Without a report, all the `tool_result` blocks, each carrying `tool_use_id`, `content` and `is_error`, are sent back together in a single user message.